The system prompt is the place to define Claude's role and personality in a role-based application built on the Claude API. Setting the role there lays a strong foundation for consistent responses, which is why it is one of the techniques for keeping Claude in character. An enterprise chatbot's system prompt might open with "You are AcmeBot, the enterprise-grade AI assistant for AcmeTechCo."